**Worked example: reviewing results in the Claude Security view**

A developer on Linux has run `claude-security --tui --provider bedrock`, and the scan by the Claude Security plugin has just finished. She presses `m` to show only the map of her code and sees three labels with `F` numbers: one red, one orange and one blue. An `F` number marks a finding, and its color gives the severity, so these are critical, high and low. A yellow one would have been medium. Earlier, an orange label with a `C` number had appeared, which meant a confirmed candidate. She presses `?` to check this against the keys and map legend.

Back at the panels, she moves through the findings with `j` and `k` (the arrow keys do the same) and presses `Enter` to read one, which works because the scan has ended. `Tab` takes her to the next panel and `Shift+Tab`, a Linux-only key, to the previous one. With `l` she opens the narration, the log of what the scan does.

One finding has the title "Not shown: the report can still hold credential values". The credential-removal step did not complete, so she must not share the report files before taking out each password, key and token.

She presses `q`. The command prints a summary and the report file paths, and it exits with code 0 despite the critical finding, because 0 means that the scan is complete or had nothing to scan, and findings do not alter it. An incomplete scan would have returned 1, and 2 would have meant that no scan started.